An overlap between a requested draft's audience and a campaign already running does not stop the draft from being staged for approval; Claude stages it and mentions the overlap in its reply. Scope stays tight in the other direction too: refreshing copy leaves the budget alone, and moving budget adds no copy. The `marketing-campaigns` skill for the Claude Commerce Agents merchant agent sets these limits on what gets staged.